**Annotated log: a Claude Code session answers a billing question**

The developer typed: "Our Claude API bill rose this month. Did prices or defaults change?" The notes below follow the agent's steps in Claude Code.

**Step 1: the agent inspects its tools.** Two of them ended in the same word:

```text
mcp__team-handbook__search_docs
mcp__claude-platform-docs__search_docs
```

*Note.* In Claude Code a full tool name begins with `mcp__` followed by the server name. Only the second server name contains `claude-platform`, so only the second tool belongs to the Claude Platform docs MCP server. The first comes from another server, and sharing the name `search_docs` does not make it one of the docs server's tools.

**Step 2: the agent uses the docs server.**

*Note.* That server is the recommended route to current platform.claude.com docs. With `search_docs` and `get_doc` available in the session, those are the tools to use. The server offers `get_navigation` and `get_api_endpoint` as well, though this question did not need them.

**Step 3: the agent reads the Pricing page**, `https://platform.claude.com/docs/en/about-claude/pricing.md`.

*Note.* Current Claude API prices appear there per million tokens, for input and for output. The agent compared both rates with the ones in the team's budget sheet.

**Step 4: the agent reads the Release Notes**, `https://platform.claude.com/docs/en/release-notes/overview.md`.

*Note.* The Pricing page shows present figures, while the developer also asked about change over time. Release Notes is the dated history of the platform, the place to check whether a model, feature, parameter or default was recently added or altered. The agent read the entries that fell inside the billing month.